Enterprise Frontier Safeguards (EFS) comes with a warning for platforms, the businesses that serve customers with Claude, whose customers hold their own bucket. A customer who both holds the bucket and sends requests might infer text that the platform adds to those requests. The system prompt, tool definitions, and tool results all fall within that text. The risk exists even when there is no Safety Case, the readable record that the customer's team reviews. Platforms should keep secrets out of anything they add.